Several hookify rules can be picked for toggling in a single prompt, because the question is sent with `"multiSelect": true`. The user sees the header "Configure" and the question "Which rules would you like to enable or disable?" Claude presents this prompt through the AskUserQuestion tool, following the instructions in the configure command of Anthropic's hookify plugin, which enables or disables existing rules.